`verifyZoomWebhook(rawBody, timestamp, signature, secret)` is the JavaScript webhook verification pattern in the Zoom plugin's Scribe batch example. It builds a message from the literal `v0`, the timestamp and the raw request body, joined by colons. It computes an HMAC-SHA256 of that message with the secret, then puts `sha256=` in front of the hex digest to form the expected signature.

```js
import crypto from 'crypto';

function verifyZoomWebhook(rawBody, timestamp, signature, secret) {
  const message = `v0:${timestamp}:${rawBody}`;
  const expected = `sha256=${crypto.createHmac('sha256', secret).update(message).digest('hex')}`;
  return crypto.timingSafeEqual(Buffer.from(signature), Buffer.from(expected));
}
```